Live pages, real consequences, and your own infrastructure describe what it means to let Claude act in a browser. Each action Claude requests is carried out by browser automation inside your application, never by Anthropic. Whatever comes back from a site counts as untrusted input, and an action on a live page can have effects in the real world, so both risks deserve review ahead of deployment. This arrangement, with Anthropic defining the tools and the client running them, is a client toolset, and this one is Claude Platform's browser use tool.